# Questions Java developers ask about Claude's tool runner

These answers cover the tool runner in the Anthropic Java SDK, a beta helper that runs tools on Claude's behalf and manages the request/response cycle.

**Where do I type the tool's name?**
You don't type it. The SDK snake-cases the name of the input class, so a class called `CalculateSum` yields the tool `calculate_sum`.

**How does Claude learn what the tool and its parameters mean?**
Two Jackson annotations carry the descriptions. `@JsonClassDescription` on the class describes the tool, and `@JsonPropertyDescription` on each public field describes one parameter.

```java
@JsonClassDescription("Add two numbers together")
static class CalculateSum {
    @JsonPropertyDescription("First number")
    public double a;

    @JsonPropertyDescription("Second number")
    public double b;
}
```

**What schema comes out of that class?**
Both `double` fields get the type `number`, both appear in `required`, and `"additionalProperties": false` is set. The tool as a whole is marked `"strict": true`, which is strict tool use.

**Can the tool's function reach my database client?**
Yes. The function is a lambda, so it can refer to objects that your application built elsewhere, such as a database client or an API wrapper.

**Which `MessageCreateParams` do I import?**
Import the beta class, `com.anthropic.models.beta.messages.MessageCreateParams`. Attach each `BetaRunnableTool` with `addTool`, and hand the built parameters to `toolRunner`.

```java
BetaRunnableTool calculateSum = BetaRunnableTool.of(
    CalculateSum.class,
    input -> BetaToolResultBlockParam.Content.ofString(
        String.valueOf(input.a + input.b)));

BetaToolRunner runner = client.beta()
    .messages()
    .toolRunner(MessageCreateParams.builder()
        .model(Model.CLAUDE_OPUS_5_6)
        .maxTokens(1024)
        .addUserMessage("What's 15 + 27?")
        .addTool(calculateSum)
        .build());
```

**How do I see Claude's messages?**
A `BetaToolRunner` works in an ordinary enhanced loop: `for (BetaMessage message : runner)`.